After leaving a startup for a large publishing house, a developer rebuilds her favorite Claude report, tokens per API key. At the publisher, a Claude Enterprise organization, the key column is empty on every row.

The Usage and Cost Analytics API (beta) serves both organization types with the same endpoints, but some dimensions belong to one type. `api_key_id` applies only to Claude Console organizations, and `slack_channel_id` only to Claude Enterprise organizations. `model` and `actor` apply everywhere, so `group_by[]=actor` gives her a breakdown by the identity behind each request.

A dimension that doesn't apply usually fails quietly: it is `null` on all rows, and its filter matches nothing. A few return an error instead when their conditions aren't met: `rbac_group_id`, `organization_id`, `claude_project_id`, project tags, and chat and session tags. Each request needs the `anthropic-beta: analytics-usage-cost-2026-08-24` header.